**Q: I've copied the export from my previous AI provider and Claude's import screen is open. What now, and will it all end up in memory word for word?**

Paste the exported text into the text box and click "Add to memory." Claude extracts the key information from it and stores that as individual memory entries, which you can review in the memory panel. Don't count on everything carrying over: memory imports are experimental and still in active development, and at this stage Claude may not always successfully incorporate imported memories. Imports are available on the web and Claude Desktop for Free, Pro, Max, Ultra, Team, and Enterprise plans.